**Expected audience** is a value on the **Client authentication** tab of a Claude Platform OAuth (beta) app. It dictates the `aud` claim of the client assertion, the JWT your identity provider signs for the app. The claim must hold exactly one audience, equal to that value:

```json
{
  "aud": "https://auth.claude.com"
}
```

Here `https://auth.claude.com` is an example, so use what your own app shows. Neither the app's client ID nor the full URL of the endpoint you call belongs in `aud`.